**Review checklist for sub-agent output before synthesis**

Use these checks on a pipeline modeled on the Claude Cookbook recipe "Using Haiku as a sub-agent", in which Claude Haiku 5.5 extracts data from PDFs and Claude Opus 5.5 writes the final response. Each check draws on the recipe's sample extraction of Apple's Q3 FY2023 statements.

**Does the report reach its end?** Look at the final sentence. The Q3 sample finishes with a Summary in prose, and that Summary breaks off at "The nine-month year" directly ahead of `</info>`, the XML tag that closes the quarter's block. A long extraction from Haiku 5.5 can arrive incomplete in this way even when the tables above the break look whole.

**Can calculated values be verified?** Separate the numbers copied from a statement from those the model derived. Haiku 5.5 made this possible for gross margin by stating the formula, (total net sales − total cost of sales) / total net sales, and then substituting the amounts: ($81,797 − $45,384) / $81,797 = 44.5%. A reviewer can redo the division and compare both inputs with the PDF.

**Did the PDF contain what the question needs?** The Q3 file consisted of condensed consolidated statements of operations, balance sheets and cash flows. Management's Discussion and Analysis (MD&A), where management typically explains sales drivers, was absent. The extraction could report that iPad sales fell 19.8% and Services grew 8.2% year over year, but Haiku 5.5 stated that the full Form 10-Q or earnings release commentary would be required to identify the specific factors behind such changes. When a sub-agent points to a missing document like this, consider adding that document to the inputs.